Moving a wedding-planning assistant from Anthropic's hosted lookup to an in-house vector search, a developer opens old logs to see how results were reported. The logs show a nested block for each search, and copying that shape for the new function's replies looks like the natural move.

Those logged blocks are `tool_search_tool_result`, the server-side format that the Claude API's built-in tool search tool uses internally. They appear in responses and stay in the history as they are, but they are the wrong template for your own search. A custom client-side implementation always answers with the standard `tool_result` format and puts `tool_reference` blocks, pointers to discovered tools, in the content:

```json
{
  "type": "tool_result",
  "tool_use_id": "toolu_your_tool_id",
  "content": [{ "type": "tool_reference", "tool_name": "check_venue_availability" }]
}
```

The API expands the reference, provided `check_venue_availability` is defined in the top-level `tools` parameter, normally with `defer_loading: true`.